**Letting an agent react while the user is away**

An agent sometimes has to respond when a PagerDuty incident opens, a message arrives in Slack or code is pushed to GitHub, with no person there to prompt it. In the Model Context Protocol (MCP), a client gets this behavior by subscribing to those upstream occurrences through a server. The mechanism is the Events extension, specified in SEP-3415, an Extensions Track proposal dated 2026-10-05 that has reached Final status. It requires protocol revision `2026-07-28` or a later one.